To save typing, Ben entered `*.example.com` and `cache.internal` when allowing hosts for his colleagues' Claude Code cloud sessions. He is an Owner of an organization with the unified HIPAA configuration applied, and developers working in their personal environments still can't reach the company registry.

Both entries are ignored. In the **Additional allowed domains** row, under the **Allow network egress** toggle at **Organization settings > Capabilities**, each host must be added by its exact name. Cloud sessions skip wildcard entries such as `*.example.com`, and they skip internal names such as those that end in `.internal` or `.local`.

Ben replaces the wildcard with the real hosts:

```text
registry.example.com
api.example.com
```

He also confirms that **Domain allowlist** is set to **Package managers only** or **None**, because at **All domains** cloud sessions can't reach any domain allowed there. He accepts the notice if one appears after the change.